**A job queue delivered the same unlink task twice**

Duplicate delivery does no harm when the task revokes a Linked billing connection by `connection_id` at `https://auth.claude.com/v1/oauth/revoke`, in the Claude Platform OAuth beta. The first run reports the connection it ended, and the second finds none left and reports an empty list. A wrong ID can produce that same empty result. To be sure, call `GET /v1/user_profiles/{id}` with `oauth_app_id` and the `user-profiles-search-2026-08-30` beta header, and look for `connection_status.type` of `disconnected`. The list that both runs return is `revoked_connection_ids`.